**Q: Our org-only Sign in with Claude app already says Active. Can I just open it to the public without affecting staff?**

Staff may be affected: opening an organization-only app can keep members from signing in until Anthropic approves it. Such an app reads **Active** without having needed a review.

For Sign in with Claude (beta), go to **Who can link** on the app's **Settings** tab in the Claude Console and choose the option on offer:

- **Any Claude user** is available when Anthropic has approved the app. Your homepage has to be on a proven domain, one you've shown you control.
- **Test users only** is available when it hasn't. Before saving, add up to 10 members under **Test users**. Then publish the app for review.